Automatic disabling of an OpenTelemetry destination happens in the Claude API for two reasons: the destination's endpoint sends a `3xx` redirect, or every delivery fails for 24 hours. A destination is the OTLP endpoint to which the API exports spans. For as long as it stays disabled, the API drops the spans meant for it. Enabling it again does not cause those dropped spans to be sent.